**Listing materials for a Connectors Directory submission**

Listing materials are the items an author has ready before submitting an MCP server to Claude's Connectors Directory through the developer portal. They are:

* A documentation URL
* A privacy policy URL
* A support contact
* An icon

An MCP App, which is a remote MCP server that surfaces interactive UI, needs carousel screenshots for its directory listing in addition to these four.